A patent-drawing description tool compares Claude Opus generations side by side, and its developer builds each ID from a formula: family name plus version number. The formula produces the wrong string for the three oldest entries.

On Claude Models on Google Cloud (Google managed), Opus IDs come in two shapes. Claude Opus 5.6, 5.5, 5, 4.8, 4.7 and 4.6 have no date: `claude-opus-5-6`, `claude-opus-5-5`, `claude-opus-5`, `claude-opus-4-8`, `claude-opus-4-7` and `claude-opus-4-6`. The three deprecated versions carry an `@` and a date:

- Claude Opus 4.5: `claude-opus-4-5@20251101`
- Claude Opus 4.1: `claude-opus-4-1@20250805`
- Claude Opus 4: `claude-opus-4@20250514`

A fixed lookup list handles both shapes. One more condition applies to the newest entry: calls to Claude Opus 5.6 return a 403 error unless the project has data sharing turned on or zero data retention approved for that model.